**Our platform team says Keycloak has full production support for MCP's enterprise-managed auth. True?**

That overstates it. Keycloak's support for the MCP Enterprise-Managed Authorization extension is marked Experimental, the status that reflects a vendor's pre-release label. What is documented is the accepting role: Keycloak, as the MCP server's authorization server, takes an ID-JAG (Identity Assertion JWT Authorization Grant) issued by an enterprise identity provider. That role has existed since version 26.7.0, behind the `identity-assertion-jwt` feature flag.

No issuing role is recorded for Keycloak, although that absence doesn't prove it is unsupported. Keycloak's guide targets revision 01 of the IETF ID-JAG draft. Products follow different revisions (the Janssen Project targets revision 04, for example), so check what your issuing IdP targets.